Changing a usage limit, adjusting model access, adding a connector, setting a banner message, or deciding which products and features users get in Claude Desktop is portal work for a Claude for Government agency. The device needs the setting that tells the app where to reach Claude for Government; after that, everything else governing the app reaches each person at sign-in. Administrators manage those choices on the tenant and organization configuration pages of the Claude for Government portal.